**Reading error kinds and stop information in C#**

Code that catches an API error exception from the Anthropic C# SDK and needs the type of error has had a property for it since 2026-03-31, when version 12.10.0 introduced `ErrorType`. Structured details about a message's stop were added to message responses on 2026-04-01 under the name `stop_details`. That April release, which also turned on gzip decompression in the client, was version 12.11.0.